Before locking down network access for a school-bus routing product, its lead developer lists the tools that her agent runs and asks which will still download anything. She runs self-hosted Claude Managed Agents and plans to turn on the egress gateway, `cma-egress`, the proxy that stands between sandboxes and the internet.

The test for each tool is whether it reads `HTTPS_PROXY` and the related proxy variables. Once the gateway is on, it is a sandbox's only route to the internet, and those variables are how sandboxes find it. A program that honors them can reach the hosts listed in the server's `egress.allowed_hostnames` setting. A program that ignores them reaches nothing, even when its host is on that list. Java tools such as Maven and Gradle don't read the variables, so the Maven build of her routing library belongs on the list of things that lose internet access.